Requirements differ from one practice area to another and from one jurisdiction to the next, which is why, according to an Anthropic customer story, flexibility matters to companies that build legal technology. One such company reports getting it from Claude, which its chief executive said provides "the flexibility to build more diverse solutions faster." He is Max Junestrand, and the company he leads is Legora.